**How do I let a few of my own staff read the transcripts and review cases in our Enterprise Frontier Safeguards bucket? Do I edit the stack?**

The Enterprise Frontier Safeguards (EFS) stack stays as it is; you grant access in the users' own IAM policies:

- `s3:GetObject` under `transcripts/`, `review-cases/`, `review-responses/`, `review-summaries/` and `review-notices/`
- `s3:ListBucket`, restricted to those folders with an `s3:prefix` condition
- `kms:Decrypt` on the bucket's KMS key

For earlier versions of a file, add `s3:GetObjectVersion` and `s3:ListBucketVersions` with the same restrictions. Grant no S3 permission on any other folder. The key your staff can now decrypt with also encrypts the files of retained data in that bucket.